# Briefing: Anthropic's Rust SDK for the Claude API

**What happened.** Rust developers gained an SDK (software development kit) for the Claude API on December 16, 2026, when Anthropic announced its availability. The release was a public beta, and it allows applications written in Rust to work with Claude through typed requests and typed responses.

**Where it runs.** Support extends past the Claude API itself. On Amazon's side, the Rust SDK works with Amazon Bedrock and with Claude Platform on AWS. On Google's side, it works with Claude Models on Google Cloud, whether Anthropic managed or Google managed. Microsoft Foundry completes the list.

| Provider | Platforms the Rust SDK works with |
|---|---|
| Anthropic | Claude API |
| AWS | Amazon Bedrock; Claude Platform on AWS |
| Google Cloud | Claude Models on Google Cloud (Anthropic managed and Google managed) |
| Microsoft | Microsoft Foundry |

**How to get it.** Installation goes through crates.io, the registry for Rust packages. Running `cargo add anthropic` installs the SDK, and Anthropic gives that command as the way to start.

**Who it concerns.** The release matters to teams that write Rust and reach Claude through the Claude API or any of the AWS, Google Cloud or Microsoft platforms named above.